SuperLawyer's listing in the Claude marketplace names three tools for its MCP server: `ask_superlawyer`, `ask_with_matter` and `list_matters`. The plugin, built by Law&Company, answers Korean law questions, analyzes case documents and lets users browse their cases from a Claude conversation. The listing gives the three tool names under the heading "Tools".